**Recognizing a citation that points at content blocks**

An application that sends Claude a document as its own list of text blocks, with citations enabled, gets back references expressed as block positions. The range appears in `start_block_index` and `end_block_index`, the quoted passage in `cited_text`, and the originating document in `document_index` and `document_title`. Code that parses Messages API responses can detect these custom content citations by checking for the type `content_block_location`.

```json
{
  "type": "content_block_location",
  "cited_text": "These are important findings.",
  "document_index": 2,
  "document_title": "Custom Content Document",
  "start_block_index": 0,
  "end_block_index": 1
}
```